The ticket in Hana's queue comes from an analyst who has signed in through the browser four times and been dropped each time with `Cloud gateway sign-in was not completed` and a TLS certificate mismatch. Hana administers the team's Claude apps gateway and finds that its replicas, the copies running behind one address, each serve their own certificate.

The repair has two steps. First, Hana serves one certificate for the gateway's hostname, for example by terminating TLS once at the ingress. Second, she has the analyst run `/login` in Claude Code again. She should also warn the analyst about what may come next: if the certificate now served differs from the one whose fingerprint Claude Code pinned, Claude Code shows the trust prompt again with a warning that the certificate changed.